A logistics company runs a freight-quoting service on the Claude API and also gives its staff Claude Enterprise. Its platform engineer has created an encryption key in AWS KMS and wants to know whether one setup covers both.

Customer-managed encryption keys (CMEK) let your own key protect Claude data, and after creating the key in AWS KMS you add it in Claude. The procedure depends on the product. On Claude Platform, the engineer adds the key in the Claude Console, verifies it, and then attaches it to a workspace, such as the one used for freight quotes. On Claude Enterprise, CMEK applies to the whole organization, and only one key can be added. The roles differ too: the setup needs an Organization Admin on Claude Platform, or an Owner or Primary Owner on Claude Enterprise.